# Memo to a product manager: why our plan lists several Voyage AI models

You asked why the retrieval plan for our Claude product names more than one embedding model. An embedding model turns content into vectors of numbers so that similar meanings can be found by comparing vectors. Anthropic has no such model of its own. We are evaluating Voyage AI by MongoDB, and we should assess other vendors as well.

These models rely on powerful neural networks that capture semantic context and compress it, as generative models do. Voyage AI's researchers tune each component of the process for quality, including the model architecture, the data collection, the loss functions and the choice of optimizer. The lineup contains both generalists and specialists.

For ordinary text, such as our marketing copy and support macros, Voyage AI recommends three general-purpose options. `voyage-4-large` gives the best quality, `voyage-4-lite` has the lowest latency and cost, and `voyage-4` offers balanced performance.

Some of our content fits a domain-specific model:

- The legal team's case summaries match `voyage-law-2`, the model for legal tasks.
- The analysts' market reports match `voyage-finance-2`, the model for finance-related tasks.
- The source repositories match `voyage-code-4`, which is recommended for code retrieval and agentic coding. Its vectors have 1024 floating-point dimensions by default. It also supports other output sizes, which means it produces Matryoshka embeddings, vectors that can be cut shorter.

Two further needs depend on the kind of content or retrieval and not on the subject. The product demos contain screenshots and recordings, and `voyage-multimodal-3.5` covers text, images and video. For the long manuals we want retrieval of individual chunks and of whole documents, which is the job of `voyage-context-4`.